**Working log: from a BigQuery analysis to a tested Agent Skill**

*Goal: capture a recurring analysis as an Agent Skill, a `SKILL.md` file of instructions that Claude reads when a task calls for it.*

**Morning.** I did the analysis with one Claude instance, which I'll call Claude A, using ordinary prompts and no Skill. I kept track of what I had to supply more than once: table names, field definitions, common query patterns, and the rule "always exclude test accounts." That list is the context worth reusing.

**Late morning.** My request was: "Create a Skill that captures this BigQuery analysis pattern we just used. Include the table schemas, naming conventions, and the rule about filtering test accounts." I set up no special system prompt and loaded no "writing skills" skill, because Claude models handle the format natively and produce suitable frontmatter and body content when asked.

**Midday.** Two editing passes followed. For conciseness, I had Claude A cut its explanation of win rate, which Claude already knows. For structure, I asked it to move the table schema into a separate reference file, since more tables may come later.

**Afternoon.** I opened a fresh instance with the Skill loaded, Claude B, and gave it related questions. I watched three things: whether it found the right information, applied the rules correctly and finished the task.

**Next step.** One Q4 query lacked a date filter. I'll report exactly that to Claude A and ask whether a section on date filtering patterns belongs in the Skill.